One reassuring line in the output was enough for a print shop's part-time sysadmin to write "fixed" in the team chat. He had swapped the leaked credential on the box that connects Claude to the job queue, then stopped reading.

His Claude Enterprise MCP tunnel runs on Docker Compose, where the check after deploying a new connect token (the host's credential for connecting) has two parts. From the deployment directory:

```bash
docker compose up -d --force-recreate --no-deps tunnel-client
docker compose logs tunnel-client
```

The first condition is that the log shows `relay authenticated`. The second is that it holds no `at capacity` line. A log that contains both phrases therefore doesn't pass, and neither does one that lacks `relay authenticated`. In either case he should look up the cause in the tunnel client errors before calling the token replacement done.